**What Claude needs on hand for monthly variance commentary**

Drafting variance commentary each month takes a template to follow, a mapping of accounts, an example of the expected format, and the month's numbers. The prior month's approved commentary serves as the format example, and the numbers come from a budget-vs-actuals export with its transaction detail, which gets added after every close. Keeping these files together in a Claude project, named something like Variance review, makes them available to each chat opened there, which is why new conversations on this topic should begin in that project.